Comment Analyzer is one of six agents in the PR Review Toolkit plugin from the claude.com marketplace. It verifies that documentation is accurate by comparing it against the actual code. Asking "Are my code comments accurate?" is a sample prompt that starts this documentation review.